Lines of code accepted, suggestion accept rate and usage patterns are among the metrics that admins of Claude business plans can see for the Claude Code coding agent. These Claude Code figures are viewed in Claude. Anthropic listed the feature as usage analytics when it announced its new admin controls on August 20, 2025.